# How to edit auto mode rules in Claude Code

In auto mode, Claude Code sends tool calls to a classifier instead of showing routine permission prompts. The `autoMode` settings block holds the classifier's rules (`allow`, `soft_deny`, `hard_deny`) and the `environment` entries that describe infrastructure you trust. The way to edit them depends on where you run Claude Code.

## In the CLI

1. Run `/permissions` in your session.
2. Select the **Auto mode** tab. It is present only when auto mode is available to that session.
3. View or change the rules and `environment` entries. You don't need to open a settings file.

Whatever you change on this tab is written to `~/.claude/settings.json`, your user settings file. Entries that come from managed settings or from the `--settings` flag are displayed, but as read-only.

## In the desktop app

The desktop app's `/permissions` does not include an **Auto mode** tab, so edit the file by hand:

1. Work out where the session runs: your local machine, a WSL distribution, or the machine you reach over SSH.
2. Open `~/.claude/settings.json` on that machine or in that WSL distribution.
3. Edit the `autoMode` block.

## To undo your edits

Run this in a shell:

```bash
claude auto-mode reset
```

Claude Code summarizes what it is about to remove and asks `Reset auto mode configuration to defaults?` before it writes anything. Adding `--yes` skips that question. The command deletes the `autoMode` section from `~/.claude/settings.json` and touches no other file, so rules supplied by managed settings or `--settings` remain in force afterwards.